To find the safety evaluations for Claude Mythos 5.1, look where those for Claude Fable 5.1 are reported, since Anthropic puts both in one document. Claude Mythos 5.1 is the counterpart of Claude Fable 5.1 that only organizations verified through Anthropic's verification programs can use. The shared document is the Claude Fable 5.1 and Claude Mythos 5.1 system card, published at https://www.anthropic.com/claude-fable-5-1-mythos-5-1-system-card.